**I have cluster and host access, but I'm not an Owner in our Claude Enterprise org. Which parts of moving our MCP tunnel to a setup-added CA will I have to hand off?**

Plan on four handoffs to an Owner or Primary Owner, who opens the tunnel's page from **Organization settings > Tunnels** in claude.ai:

1. Finding the certificate authority (CA) that setup added under **Certificates**.
2. Comparing it with the CA fingerprint you print from the install.
3. Revoking the old CA once the tool call test passes.
4. Revoking the install's setup tokens under **Setup tokens**.

The `openssl verify` check happens in the cluster (Helm) or on the first host (Docker Compose). Research preview tunnels need release 3.0.0 or later.